A team manager starting a rewrite of a booking system expects the setup questions to arrive as chat text and is surprised to see two pop-ups instead. The `modernize-preflight` command in Anthropic's code-modernization plugin tells Claude to ask its five opening questions (Check 0) with the AskUserQuestion tool, a pop-up, and never in chat text. That tool takes at most four questions per call, so questions 1–4 go in one call and question 5, about what is off limits, goes in a second.

Each question gets its own options, one of them "Don't know", and the manager can type an answer instead. Claude is told not to print the questions in its reply and not to answer them itself. While the pop-up is open, Claude runs the other environment checks, because none of them needs the answers.